A designer at a game studio transferred to the narrative team and complains that she still can't use the Claude capabilities that her new teammates have. The studio's administrator, Luca, has already moved her in the company directory and given her a custom role.

The studio is on the Claude Enterprise plan with SCIM provisioning, which syncs members and groups from the identity provider. Luca needs a group sync. It updates the organization's record of which SCIM groups exist and who belongs to them. That record matters because group membership determines which capabilities members with custom roles can use, along with group spend limits. To run it, Luca goes to Organization settings > Groups, clicks "Check for updates" under SCIM sync, and selects groups. A member sync covers something else: the mapping of members to seats, seat tiers, and seat roles.